**Will deleting the workspace block switch Claude off in Slack?**

*Question: We need Claude off by default in our Slack workspace. My plan was to delete the `anthropic_beta_claude_tag_slack_workspace` block and apply, since destroying a resource undoes it. Right?*

That plan won't turn Claude off. Destroying this resource in Anthropic's Terraform provider keeps the workspace and its Claude Tag settings, so a stored `enabled = true` stays in place.

Channels work differently, which may be where the assumption came from. Destroying an `anthropic_beta_claude_tag_slack_channel` resource removes that channel from Claude Tag and deletes its settings, sessions, memory and other Claude Tag data, and that can't be undone. Both resources call the Claude Tag API, which is in beta and available only to Claude Enterprise organizations.